# Design note: auditing managed settings before a Claude Code runner update

**Context.** Our Claude Code cloud sessions run on self-hosted runners, a public beta feature on Team and Enterprise plans. We are moving the fleet to v2.1.345 or later and preparing for auto mode's checks to move to the server by February 16, 2027. The runner image contains a managed settings file, and our organization also has server-managed settings. Runners start with `--trust-workspace false`, and sessions call the Anthropic API through `HTTPS_PROXY`.

**Decision 1: remove cloud provider settings.** The image's managed settings file still holds Amazon Bedrock settings from an earlier trial. Bedrock or Google Cloud settings should be deleted from that file before the update unless sessions are meant to bill the cloud account. We don't want that billing, so they come out. A team that does want it would keep them.

**Decision 2: add blocking hooks.** Several repositories define hooks that block tool calls. Because `--trust-workspace false` ignores a repository's hooks, we add them to managed settings before updating. They go in the runner image's file and also in server-managed settings, since we have those. A team without server-managed settings would use the image's file alone.

**Decision 3: drop the betas variable.** The file sets `CLAUDE_CODE_DISABLE_EXPERIMENTAL_BETAS=1`, which turns off server-side auto mode checks. We considered keeping it and adding `CLAUDE_CODE_AUTO_MODE_SERVER=1`, the approach for a gateway or cloud provider that needs the betas variable. We rejected it because the override has no effect when sessions call the Anthropic API directly or through `HTTPS_PROXY`, as ours do. We will remove `CLAUDE_CODE_DISABLE_EXPERIMENTAL_BETAS` once our proxy accepts beta features.